While tidying the configuration of a bike-share maintenance scheduler, a developer finds the string `managed-agents-2026-04-01` with no comment beside it. The scheduler's agent reports to a small server whenever it needs a mechanic's answer. She suspects the dated string is a leftover and considers deleting it.

It should stay. The string is a beta header, and beta headers on the Claude API give access to experimental features and new model capabilities before those become part of the standard API. This particular one is the required header for Claude Managed Agents webhooks, the notifications that tell her server about major state changes such as `session.status_idled` (the agent is waiting for input). Webhooks are in beta on every model, on the Claude API and on Claude Platform on AWS, so no choice of model makes the header unnecessary. A useful comment would say that it opts the scheduler in to a beta feature.